Before updating a Claude Tag Bundle credential, SDK code can check whether the Claude Tag API will accept the change, since a read-only credential answers updates and deletes with `400` and `credential_read_only`. The name to check depends on the language. Go and C# code reads `ReadOnly`, with a capital first letter, while Java and PHP code uses the camel-case `readOnly`. In the API's own field naming, it's `read_only`. The Claude Tag API is a beta that only Claude Enterprise organizations can use.